Separate folders such as `./plugins/finance` and `./plugins/legal` keep the plugins in a marketplace repository from being nested in one another, which a Claude Team or Enterprise organization needs if it wants to hide any of them. After a nested layout is reorganized this way, the moved files remain in the outer plugin's earlier versions. The setup to check for is a plugin whose `source` in `marketplace.json` is `./`, since that value puts all the repository's other plugins inside its folder.